A client reading a performance report can see what happened in their accounts over the reporting period: which trades were executed, what was contributed and withdrawn, what dividends and interest were received, what fees were charged and what rebalancing took place. These five items are the activity summary in client-report, a skill of the meeting-prep-agent plugin in Anthropic's anthropics/financial-services repository.